**Answering `AskUserQuestion`, interactive MCP tools and `ask` connectors**

`AskUserQuestion`, MCP tools marked `_meta["anthropic/requiresUserInteraction"]` and connector tools that the organization set to `ask` share one handling path in the Claude Agent SDK. In permission modes other than `dontAsk`, the app answers these calls in its `canUseTool` callback, the function that decides tool calls still needing approval. No allow rule approves them. A connector call can be recognized by the reason it arrives with: `Your organization requires approval for this tool`.